**Everything I've built so far is prompt text. What kind of thing is a skill physically, and when does the agent see it?**

In Claude Managed Agents (beta), a skill is a reusable resource that lives on a filesystem. It packages domain-specific expertise, namely workflows, context and best practices, which turns a general-purpose agent into a specialist. It loads on demand, and the agent uses it when it's relevant to the task at hand.

A prompt has a different job: it gives conversation-level instructions for a one-off task. "Summarize these three files" is prompt material. A procedure for preparing every monthly report fits a skill, because once it exists as a skill you no longer have to provide the same guidance again in each conversation.